**Q: If I set `max_items = 0` on `anthropic_beta_rbac_role_permissions`, I get an empty list, right?**

No, you get everything. In the Anthropic Terraform provider (`anthropics/anthropic`, public beta), the `anthropic_beta_rbac_role_permissions` data source lists the permissions of an RBAC role, and its optional `max_items` argument is a Number that sets the maximum number of items to fetch. If `max_items` is unset or 0, all items are fetched, so zero behaves the same as leaving the argument out. To limit the result, give it a positive number. This configuration fetches at most 10 permissions:

```hcl
data "anthropic_beta_rbac_role_permissions" "example" {
  rbac_role_id = "<ID of the RBAC Role>"
  max_items    = 10
}
```